Start at 128,000 tokens when Claude Opus 5.6 does agentic coding, or at 64,000 for other work at `xhigh` or `max` effort, and use streaming for responses at those sizes. The generous figures exist because the model's thinking is charged against the same limit, so a small one can truncate a lengthy turn. These values go in the Messages API parameter `max_tokens`, spelled `MaxTokens` in C# and Go and `maxTokens` in Java and PHP.